Several Claude Code mod operations are translated into simpler calls before a HIPAA organization's denies apply. Opening a web page becomes `$.process.run` of the opener plus the URL. Core's Git reply to `$.vcs.diff` becomes a `git diff` run, `$.fs.list` per folder down to a file it would name, and `$.fs.read` of a file it would patch. `$.fs.remove`, `$.fs.rename` and `$.fs.copy` become `$.fs.write` of changed paths and `$.fs.read` of the read path, then, given a `Bash` or `PowerShell` rule, runs of `rm` and `rmdir`, `mv` or `cp`; writing non-UTF-8 bytes also becomes a `tee` line. These mappings belong to `hipaa-default`.